`skills/oauth/references/granular-scopes.md` is a reference file in the Zoom plugin, a partner-built Claude plugin for planning, building and debugging Zoom integrations, kept in the anthropics/knowledge-work-plugins repository on GitHub. The file is titled "Granular OAuth Scopes" and consists of tables that pair each Zoom API endpoint with its granular scopes. It credits Zoom's developer documentation page at https://developers.zoom.us/docs/integrations/oauth-scopes-granular/ for its content. Among its Zoom Phone tables are Call Logs, Call Queues and Carrier Reseller.